A logistics manager at a furniture maker ships pallets across the country and hires outside trucking companies to move them. Before handing over a shipment, he wants to know who he is dealing with. While browsing the Claude marketplace he finds a plugin from FlitIQ and wonders whether the product is meant for someone in his role or only for freight brokers.

The FlitIQ listing answers this directly. It describes FlitIQ as an FMCSA carrier intelligence tool used by three groups: brokers, shippers, and 3PLs (third-party logistics providers). As a shipper, he is one of the named users. The listing also states the purpose and the timing: these groups use FlitIQ to vet motor carriers before they book a load. The plugin, called FlitIQ — FMCSA Carrier Intelligence, brings that vetting into Claude and requires a FlitIQ Pro or Team subscription.